**Updating a Claude Managed Agents agent without fetching its version first**

Changing an agent's configuration does not have to start with a request to learn which version is current. The Claude Managed Agents API (beta header `managed-agents-2026-04-01`) accepts an update that omits the version. Callers that want the version to serve as a concurrency key can still include it. This behavior belongs to `agents.update`, where the current version is an optional argument.